The graph-maker component is part of Graph Maker, a plugin by Pagespool in the Claude marketplace. Its description says to use it "when someone has numbers and wants to see them as a graph or a chart." The examples it gives for a line graph are temperatures, running times, savings, sales, visitors, prices and the growth of a puppy.